Alexa Vignone, President and Chief Revenue Officer of Salesforce, commented on Salesforce in Claude, the plugin that Anthropic built with her company, in Anthropic's announcement of the beta. She said: "With Salesforce in Claude, sellers can start the day with the pipeline review already done and the account history already there. That time goes straight back into customer conversations."